The session was created, a vault was passed in `vault_ids`, and yet Claude Managed Agents (beta) reports `mcp_authentication_failed_error` for a Model Context Protocol (MCP) server. One possible cause is that the credential was never used. When no credential in the vault refers to the same server as the `url` in the agent's `mcp_servers` entry, creation still succeeds and the platform tries to connect without authentication, which fails on a server that requires it. The value to compare against the declared URL is the credential's `mcp_server_url`.